**One Slack channel, read twice: an annotated comparison**

In the Claude Tag API (beta, Claude Enterprise organizations only), any `GET` that returns channels or workspaces accepts the `include_inherited` query parameter (`includeInherited` in Java and PHP, `IncludeInherited` in C# and Go). The default, `false`, fills `settings` with what the object stores and `null` for the rest. With `true`, `settings` holds the values that apply after inheritance.

Suppose a channel stores only instructions, its workspace stores a model and instructions, and the organization's Slack defaults set the guest policy. The `sources` field (`Sources` in C# and Go), which every channel or workspace object holds, names these origins:

| Setting | Source with `false` | Source type with `true` |
| --- | --- | --- |
| `enabled` | `null` | `default` |
| `model` | `null` | `slack_workspace` |
| `guest_policy` | `null` | `slack_default` |
| `instructions` | A list naming the channel | A list: workspace, then channel |

`enabled` and `guest_policy` are never `null` in the second read. A model stored on the channel would have the channel as its source in both reads. The model's source above looks like this:

```json
{"type": "slack_workspace", "slack_workspace_id": "slws_011CZkZnWa7xPc3uJfZe5LgT"}
```

That type also covers settings stored on the workspace's Grid. `slack_channel` and `slack_parent_channel` (the channel that a code channel was started from) carry `slack_channel_id`. `slack_grid_channel`, the same channel under another Enterprise Grid workspace, carries `slack` with Slack's own `workspace_id` and `channel_id`. `slack_default` and `default` (the built-in value) have no ID field, and an ID field that exists is never `null`.

Instructions alone get a list, with every contributing level ordered broadest first. The list is empty when no level adds text, and a stored read can name only the channel or workspace itself.